Two hostnames with two conditions apiece make up a passing forward proxy test for an MCP tunnel client in Claude Enterprise. For each of the `relay.anthropic.com` hostnames, the route must name your forward proxy and the connection test must succeed. One good hostname isn't enough. The route appears on a `path` line, whose leading `SKIP` is expected because another check exercises the connection. That other check prints the `auth` line, which has to start with `OK`. All of these lines come from the tunnel client's `doctor` command.